**`ANTHROPIC_API_KEY`, `ANTHROPIC_AUTH_TOKEN` and `ANTHROPIC_BASE_URL` under other providers**

These three environment variables are ignored by a self-hosted Claude Managed Agents server whenever `inference.provider`, the setting that selects where model calls go, holds a value other than `anthropic`. Under `bedrock`, `vertex`, `foundry` or `gateway`, the server needs no Claude API key. One exception exists: with a model gateway, you can tell the server to read the gateway's key from one of those variables.